**Who actually reads `deny_reason` and `reference_id` once my Inference hooks server sends them? Trying to decide what text goes where.**

Both are optional fields in the verdict that a Claude Enterprise organization's AI security server returns, and they serve different audiences. `deny_reason` is written for the end user, who sees it when `action` is `"deny"`. On a file frame, the request that carries an uploaded file for checking, it might not reach them, and on an `"allow"` it is ignored.

`reference_id` never appears to the end user. It is your own identifier for the evaluation, recorded on the denial's `inference_hooks_request_denied` compliance activity. Keep it opaque, like `scan_01HXPT4R9V`, with no request content and no personal data in it.